**An automated update that should not be merged on autopilot**

Kwame leads a small team that builds invoicing software. A dependency bot has opened a pull request moving the Anthropic Foundry SDK for TypeScript from 0.6.0 to 1.0.0. The team usually merges these once the build passes, and a junior developer asks whether this one is any different.

It is. Version 1.0.0 of the Anthropic TypeScript Foundry SDK, released on 2026-10-21, added support for the new API version `2026-10-21`, and the changelog flagged this as a breaking change. A breaking change is one that may require existing code to be adjusted.

Version 1.0.0 is therefore the release to adopt for API version `2026-10-21`, with care. Kwame assigns a reviewer and has the team test its Claude calls before merging. A jump from 0.6.0 straight to 1.1.0 or 1.2.0 crosses the same boundary.